An overnight data-cleaning agent that Farah wrote with the Claude Agent SDK sometimes finishes normally, sometimes dies on an API error, and sometimes gets interrupted. In the morning she can't tell which happened.

Three hooks, which are callbacks the SDK runs on agent events, separate these endings:

- `Stop` fires when agent execution stops, for example to save session state before exit. It works in Python and TypeScript.
- `StopFailure` fires when the turn ends with an API error instead of a normal stop. Use it to log failures or send alerts. It is TypeScript-only.
- `Interrupt` fires when an interrupt ends the main conversation's turn. Use it to log the interrupt's source and reason. It is TypeScript-only.

If Farah's agent is in TypeScript, she registers all three in the `hooks` option. In Python, only `Stop` is available among them.